**When to refuse `ema_issuer:manage`**

`ema_issuer:manage` is the scope Claude requests to start express admin setup, which registers a trusted issuer for Enterprise Managed Auth on Claude Team and Enterprise plans:

```http
GET /authorize?response_type=code
  &client_id=your-registered-client-id
  &redirect_uri=https://claude.ai/api/mcp/auth_callback
  &scope=ema_issuer:manage
  &resource=https://mcp.example.com
  &state=opaque-value
  &code_challenge=pkce-challenge&code_challenge_method=S256
```

The connector's server must refuse this scope when the person approving it isn't an administrator of the workspace, meaning the customer's tenant in the developer's product. It must also refuse the scope when the request is for another client, or when the redirect URI doesn't match in full.